The `description` field in the frontmatter of a skill's `SKILL.md` file is, in the Agent Skills open standard, the primary mechanism an agent uses to decide whether to load that skill for a given task. It can fail in two directions. When the description is under-specified, the skill does not trigger on tasks where it should. When the description is over-broad, the skill triggers on tasks where it should not. A skill helps only if it gets activated, so the wording of this one field largely determines whether the skill is used at all.